A developer who authenticates with gcloud can stream the results of a Claude Message Batch with this command:

```bash
curl https://claude.googleapis.com/v1/projects/$ANTHROPIC_GOOGLE_CLOUD_PROJECT/locations/global/workspaces/$ANTHROPIC_GOOGLE_CLOUD_WORKSPACE_ID/invoke/v1/messages/batches/$MESSAGE_BATCH_ID/results \
    -H 'anthropic-version: 2026-10-21' \
    -H "Authorization: Bearer $(gcloud auth application-default print-access-token)"
```

The shell runs the gcloud command first and inserts the access token into the `Authorization` header. The project, workspace ID and batch ID are all path segments, and the command sends no workspace header. This request is Retrieve Message Batch results as it is called on Google Cloud (Anthropic managed).